**Default models in a Claude Enterprise organization**

An organization on the Claude Enterprise plan can decide which Claude model its members' new conversations begin on. That model is called the default model. The controls are in Organization settings > Models, and three kinds of people can manage them: Primary Owners, Owners, and members whose custom role grants the Identity & Access permission.

Defaults exist at two levels. The organization default covers every member. A custom role default covers the members assigned to that role, and for them it takes precedence over the organization default. An organization can therefore run on one default everywhere, or keep most people on Anthropic's recommended default while one group starts on a different model.

Setting or changing a default has a direct effect on the model picker: the new default replaces whatever model each member currently has selected. From then on, new conversations in chat, Cowork, Claude Code, Claude for Office, Claude Design, and Claude Science open on the chosen model. Some models are not offered in every one of these products. Where the chosen model is unavailable, that product uses Anthropic's recommendation as its default.

A default is only a starting point, and members remain free to choose another model for any conversation. Unless an admin configures otherwise, Claude remembers each person's most recent choice and uses it for that person's next conversation. Suppose the organization default is Claude Sonnet 4.6 and a member switches one conversation to Claude Opus 4.7. That member's following conversations begin on Opus 4.7. When an admin later updates the default again, the new default replaces the member's selection.